**My instinct is that each Skill should do one job rather than cover a whole department's work. Is that the recommended scope?**

Yes. Anthropic's November 19, 2025 article on creating Skills recommends single-purpose skills, and it warns against going too small as well. It gives three examples. "SEO optimization for blog posts" is the right size, because it is focused enough to carry specific instructions and broad enough to be reused. "Content marketing helper" is too broad. "Add meta descriptions" is too narrow. A good scope sits between those last two.